`fallback-credit-2026-06-01` resembles the two `server-side-fallback` betas (`server-side-fallback-2026-06-01` and `server-side-fallback-2026-07-01`) in what it delivers for Claude's fallback credit beta: a refusal gets the token fields, but the object form and the `usage.fallback_credit` outcome are absent. Those come only with `fallback-credit-2026-07-01`. The request that might be refused needs one of the four, the retry needs one as well, and the two choices may differ. Avoid `server-side-fallback-2026-07-01` on Amazon Bedrock and Claude Models on Google Cloud (Google managed), where it causes a 400 error.